**Q: So I've been poking around the initiating-coverage skill and I'm curious: besides income and valuation tables, what else does the final report pull out of the model?**

A Scenario Comparison table is one. Task 5 (Report Assembly) of the initiating-coverage skill, in Anthropic's anthropics/financial-services repository, has Claude extract it in full from the `Scenarios` tab built in Task 2, the financial model. Metrics such as Revenue, EBITDA and margins are the row headers, and the columns are Bull, Base and Bear. Seven other supporting tables are listed for extraction: the cash flow statement, balance sheet highlights, key metrics dashboard, margin bridge, working capital schedule, TAM (total addressable market) sizing table and market share table.